**I run a technology team and keep wondering why an AI company would bother starting a training academy. What problem does Anthropic think Claude Frontier Academy solves?**

Anthropic's answer is talent, which it calls one of the most pressing issues in AI implementation. In its words, "A small team of high-agency people with the right skills and access to Claude can transform an entire company." The hard part, Anthropic says, is building that depth of talent: engineers with the highest level of AI fluency, able to take Claude from an idea to a system in production and turn it into faster processes and new products and services. Claude Frontier Academy, where organizations nominate their strongest people for hands-on training with Claude, is Anthropic's response to that difficulty.